A chief medical officer reads only the opening overview of a trial forecast. She wants to be sure that the sentences there are not clipped when the overview runs over its length limit.

The condense_part prompt of the Clinical Trial Forecast skill (Anthropic's repository anthropics/life-sciences) gives Summary parts their own rule in its fifth cutting step:

```
5. A Summary part is condensed only by cutting whole bullets or sentences of lower load, never by shortening the sentences that remain.
```

Load refers to the ranking, supplied in the prompt, of where the forecast's uncertainty sits. Claude is told to meet the word ceiling in a Summary by removing entire bullets or sentences that carry less of it. A sentence is either dropped whole or left at its full length, so the Summary loses items without its remaining sentences being trimmed.